**`"stop_reason": "tool_use"` from a running script**

`"stop_reason": "tool_use"` is what the Claude API returns in programmatic tool calling (`code_execution_20260120` or later) when Claude's code reaches a call to your tool and pauses. A `container` object accompanies it. The `content` array shows the script in `input.code` of a `server_tool_use` block named `code_execution`, and the pending call as a `tool_use` block. An abbreviated response:

```json
{
  "role": "assistant",
  "content": [
    {
      "type": "server_tool_use",
      "id": "srvtoolu_abc123",
      "name": "code_execution",
      "input": {"code": "..."}
    },
    {
      "type": "tool_use",
      "id": "toolu_def456",
      "name": "query_database",
      "input": {"sql": "<sql>"},
      "caller": {"type": "code_execution_20260120", "tool_id": "srvtoolu_abc123"}
    }
  ],
  "container": {"id": "container_xyz789", "expires_at": "2026-01-20T14:30:00Z"},
  "stop_reason": "tool_use"
}
```